A project whose security goals differ from the default exclusions, which cover categories such as Denial of Service and open redirect vulnerabilities, does not have to accept them unchanged. The filter that drops low-impact and false positive prone findings can be adjusted to suit that project. This tunable filtering belongs to the Claude Code Security Reviewer, the GitHub Action for reviewing pull requests that lives in the anthropics/claude-code-security-review repository.